# How to build a three-state stream handler for advisor requests

A client that streams Messages API responses with the advisor tool (beta, type `advisor_20260301`) can be modeled with three states. The executor is the model that does the task, and the advisor is the model it consults.

**State 1: executor streaming.** Handle events as usual. A `server_tool_use` block with `name: "advisor"` announces a consultation. Move to the next state when that block's `content_block_stop` arrives.

**State 2: waiting.** The advisor sub-inference does not stream, so the connection goes quiet. Standard SSE `ping` keepalives come roughly every 30 seconds and nothing else is sent. A short consultation may finish before any ping appears, so the handler must not require one.

**State 3: result received.** One `content_block_start` event carries the complete `advisor_tool_result`. Read it directly and allocate no buffer, since no deltas follow for this block. Return to state 1, because executor output starts streaming again.

**Recording tokens.** A `message_delta` event follows with an updated `usage.iterations` array that includes the advisor's counts. A response with a single consultation can list a `message` entry, then an `advisor_message` entry naming a model such as `claude-opus-5-6`, then another `message` entry. Only the two `message` entries are added into the top-level `usage` fields.

Store the array itself. The top-level `input_tokens` is a sum over executor iterations, and each iteration re-sends the growing conversation along with earlier output. With executor inputs of 412 and 1348 tokens, the total reads 1760, which is larger than either prompt. Cost tracking needs the per-iteration entries.